**Q: I believe the tool-runner end-to-end tests in anthropic-sdk-typescript don't call the real Claude API on a normal run. True? Also, where do tests for the platform packages go?**

True. According to the CLAUDE.md in anthropics/anthropic-sdk-typescript, the tool-runner end-to-end tests replay decompressed `nock` fixtures, which are recordings kept in `tests/lib/tools/nockFixtures/`. They reach the real API only when `NOCK_RECORD=true` is set to re-record those fixtures.

Tests for a platform package live in `packages/<name>-sdk/tests/`. The platform packages are the separately released clients in `packages/{aws,bedrock,foundry,google-cloud,vertex}-sdk`, so the Bedrock client's tests belong in `packages/bedrock-sdk/tests/`.